An agent could take control of a whole Kubernetes node, including all the pods on it, if the node's kernel has a flaw and the agent's commands run on that same kernel. In self-hosted Claude Managed Agents, this risk belongs to one configuration: sandboxes running as ordinary containers under `runc`. Kernel sharing is what distinguishes `runc` from gVisor and Kata, the sandboxed runtimes that Anthropic recommends.